**What is this `between_tools` thinking type, and can I attach `display` to it?**

`between_tools` is the Messages API value that turns off up-front thinking on Claude Sonnet 5.5 (`claude-sonnet-5-5`). Up-front thinking is the thinking that comes ahead of the response. Without a `thinking` parameter, Claude Sonnet 5.5 uses adaptive thinking.

You can't attach `display`, because the `between_tools` type takes no other field. The object contains `type` alone, and the request must run at `high` effort or below:

```json
"thinking": {"type": "between_tools"},
"output_config": {"effort": "medium"}
```

Don't substitute `thinking: {"type": "disabled"}` on Claude Sonnet 5.5, since that type returns a 400 error there.